`/effort` and `/fast` were added to Claude Code's agent view in version 2.1.299 (October 14, 2026), where they set what new sessions start with. Typing a bare `/model`, `/effort` or `/fast` in agent view began opening a picker. In the same release, `/usage` gained warnings for max effort, workflows, always-on context and large tool results.